Priya maintains an activity log for a travel agency's browser agent. She wants one parser that handles uploading a file, looking up elements, filling in a form field and reading a page, and she would rather not write four.

One parser works, because the Claude Messages API gives these four browser actions tool use blocks with the same fields. The types are `BrowserFileUploadToolUseBlock`, `BrowserFindToolUseBlock`, `BrowserFormInputToolUseBlock` and `BrowserGetPageTextToolUseBlock`, and each one carries:

- `type: "tool_use"`, which is also the default
- `id`, a string
- `caller`, the party that invoked the tool call
- `input`, the action's own input object
- `name`, the action's name
- `toolset_name: "browser"`

Her parser can read all six fields the same way and then branch on `name`, which is `"file_upload"`, `"find"`, `"form_input"` or `"get_page_text"`. That value tells her which input type `input` holds.